**I saw Anthropic's sample LiteLLM configs for the Office add-ins. I assume that means LiteLLM is Anthropic's product, or at least something they've vetted?**

Neither is the case. LiteLLM is a third-party proxy service, and Anthropic does not endorse, maintain, or audit its security or functionality. It is one of several products, along with Portkey, Kong, and others, that can act as the LLM gateway for Claude for M365, the connection path in which add-in requests pass through your gateway to your chosen provider.

Anthropic's example configurations route Office add-in requests through LiteLLM to Anthropic, Amazon Bedrock, Google Cloud Vertex AI, or Azure (Microsoft Foundry). They are informational, they may become outdated, and you use them at your own discretion. Avoid LiteLLM PyPI versions 1.82.7, 1.82.8, and 1.107.0, which contained credential-stealing malware.